**Q: My download script retries every failed request. One Artifact version keeps returning `422` with `file_set_unavailable` from the Compliance API. How long should it keep trying?**

It shouldn't retry this one at all. On `GET /v1/compliance/apps/code/artifacts/{artifact_id}/versions/{version_id}`, the error code `file_set_unavailable` means that three things are true: the request sets `multi_file_format=zip` (asking for a ZIP archive), the version has more than one file, and one of those files has a path the API cannot export.

Have the script stop on this code. Don't confuse it with the endpoint's other `422` code, `multi_file_unavailable`, whose message may tell you to add `multi_file_format=zip`, or with a `503`, which should be retried with backoff.